In a large repository, a platform engineer keeps guideline files in the root folder and in several subfolders. She wonders which of them an automated reviewer gathers, and what it does before judging any code.

The `/code-review` command of Anthropic's code-review plugin, published in anthropics/claude-plugins-official, runs two preparation steps after its check on whether a review is needed. In step 2, a haiku agent returns a list of relevant CLAUDE.md files, the repository's guideline files. It returns their file paths and not their contents. The list includes the root CLAUDE.md, if one exists, and any CLAUDE.md files in directories containing files that the pull request modified.

In step 3, a sonnet agent views the pull request and returns a summary of the changes. The four parallel review agents are launched only after both steps, in step 4.